Every Monday, a financial advisor named Kenji meets a client early and spends Sunday night preparing. He would like the preparation to happen while he sleeps with his laptop shut. Since the update Anthropic announced on July 7, 2026, rolled out as a beta starting with Max users, Claude Cowork continues working in the background after the laptop closes, and scheduled tasks run with no device online. Cowork is the product where a user hands Claude a task to carry out across connected tools. Anthropic's illustrative example fits Kenji closely: set Monday's client prep for 6 am, and Claude works through the email threads, transcripts and recent news, builds the briefing doc, and leaves the follow-up email drafted but unsent. Kenji would then review both in the morning.